# Questions about starting, pausing and stopping `/install-github-app`

`/install-github-app` is the Claude Code command for quick setup of the Claude Code GitHub Action, which runs Claude Code in the workflows of a github.com repository.

**Which part happens in the browser?**
The app installation does. Setup opens the Claude GitHub App page at github.com/apps/claude, and there you install the app and let it access your repository. Be aware that installing grants the app several permissions. When that is done, switch back to Claude Code and press Enter to continue.

**Can I install the app today and add workflows another day?**
Yes. Decline the workflow setup, and you are left with only the Claude GitHub App installed. Run `/install-github-app` again when you are ready.

**Must I take both workflows?**
No. After you select **Set up GitHub Actions workflows**, the list offers one workflow for `@claude` mentions and another for pull request review. Either can be deselected.

**What happens if I quit in the middle?**
Press Esc in Claude Code. A change that is already being written to the repository is finished first, and nothing new is started after it. Some changes may therefore already exist, and the closing message names them, such as a secret that was saved or a branch that was pushed.

**Does the command cover Amazon Bedrock?**
Quick setup works with the Claude API and with Claude subscriptions. Amazon Bedrock, Google Cloud's Agent Platform, and Microsoft Foundry users follow the separate instructions for using Claude Code GitHub Actions with cloud providers.